A startup founder showed her finance chat demo to friends, restarted the server overnight, and found that the assistant had lost the thread of every conversation. She wonders whether the app is ready for real customers.

The copilot-kit-ag-ui quickstart in the anthropics/claude-quickstarts repository calls its setup fine for a demo but not for production. The record of which chat thread belongs to which Claude Managed Agents session is kept in the bounded in-memory default store of the `@ag-ui/claude-managed-agents` adapter. The quickstart wraps that store in `index.ts` only to log each new session's Console trace URL.

As a result, a server restart starts fresh sessions, and the old sessions are not deleted. Where this matters, the adapter accepts a persistent `sessionStore`, which her developer would supply in place of the default.